**Setup token revocation comes before your own certificates**

The setup token is an Owner's token that the setup component of a Claude Enterprise MCP tunnel uses to add a certificate authority (CA) through the tunnel certificate API, which is in beta. If the tunnel already has such a token and you choose "Your own CA" or "Your own server certificate", handle the token before you set up the certificates. Ask an Owner to revoke it under **Setup tokens** on the tunnel's page, and then check the tunnel's CAs. The check matters because revoking a token doesn't remove a CA that it added.